**Review checklist for a draft campaign brief**

These checks compare a draft against the message and calendar guidance in the campaign-plan skill, which belongs to the marketing plugin in Anthropic's knowledge-work-plugins repository.

**Message components**

- The core message is a single sentence and captures what the audience should think, feel or do.
- There are 3-4 supporting messages that give evidence, address objections or elaborate on benefits.
- Every supporting message has proof points: data, case studies, testimonials or third-party validation.
- The draft explains how the offering differs from alternatives, and it treats doing nothing as one of them.

**Message hierarchy**

The skill orders messaging around four questions, and the draft should answer them in sequence.

1. "Why should I care?" The answer addresses the pain point or opportunity.
2. "What is the solution?" The answer positions the offering.
3. "Why you?" The answer differentiates the offering from alternatives.
4. "What should I do?" The answer is the call to action.

**Content calendar**

- Planning began from milestones such as the launch, event dates, product releases and seasonal moments.
- Dates were set by working backward from what must be live and from production lead times.
- Content covers all three funnel stages: awareness, consideration and conversion.
- Related pieces are batched into weekly or bi-weekly themes.
- No single channel dominates, and the audience meets the campaign across touchpoints.
- Flexibility is built in, with 20% of slots left open for reactive or opportunistic content. A calendar with every slot already assigned misses this step.